Ten minutes after editing a config file, a developer at a subtitle-translation service remembers that the team wanted last quarter's safety reviews for a retrospective. The edit gave those reviews an expiry date on their self-hosted Claude Managed Agents server. Her first idea is to switch the whole review feature off and freeze things.

That won't save the data. The feature is risk detection, which reviews agent sessions and flags risky ones, and the setting she changed is `risk_detection.retention_age`. Once that change is applied, deletion of reviews and past checks starts about a minute later. It continues even if risk detection is turned off, and it can't be undone.

The moment to decide is therefore before applying the change. With no value in `risk_detection.retention_age`, which is the default, nothing is deleted, so the team can leave the key unset until the retrospective is finished.